Cleanup recommendations for a contact list are available through a command in the ActiveCampaign plugin for Claude. They accompany an analysis of how healthy the contact list is, what its engagement levels are and how good the data quality is. The slash command that performs this analysis, as named in the plugin's marketplace listing, is `/audience-health`.